**`unverifiable` (srt Windows profile grant)**

`unverifiable` marks an exclusion whose deny cannot be written and which could not be examined, in the Windows (alpha) profile read grant report of Anthropic Sandbox Runtime (srt). Each item gives a `cause`: the user may not read the access list, the sandbox account is not known, the path is not on a local drive, or the look failed. `callerReads` says whether the user can read its content. One the user can read without seeing its access list is treated as readable to sandboxed commands and reported with the `unprotected` ones. A session starts either way, and `getWindowsProfileReadWarnings()` returns `profile_exclusion_unverifiable`.